**The MongoDB Atlas Plugin for Claude: An Overview**

MongoDB Atlas is a plugin in the Claude marketplace. Its listing summarizes the purpose in one line: "Manage MongoDB Atlas resources and read & write cluster data." The plugin therefore has two jobs, and a user does both directly through Claude. One job is administering Atlas, and the other is working with the data held in a cluster.

According to the listing, the plugin connects to any MongoDB cluster or Atlas project. With that connection a user can run queries and aggregations, inspect schemas and indexes, and read or write documents. All of this is requested in natural language.

The data side covers reading as well as changing. For reading, the plugin runs finds, aggregations and counts. For changing, it inserts, updates or deletes documents, and it also creates collections and indexes. Because deletes and updates are among its features, the plugin is not limited to read-only access.

The administrative side is described as managing Atlas infrastructure. It has three parts: creating and upgrading clusters, managing database users and IP access lists, and inspecting cluster metadata. The metadata inspection reaches across a user's projects and organizations and is not confined to a single cluster.

A further feature concerns knowledge about MongoDB itself and not the user's own data. The plugin can query official MongoDB documentation and expert guidance directly from what the listing calls the assistant knowledge base. A person who is unsure how a MongoDB feature works can ask through the same plugin that operates on the cluster.